**Deciding on async tools before the first threaded request**

Plan for async tool calls before a Claude Messages API message thread begins. Later requests on the thread, called continue requests, have no ability to send `tools`. The wait tool that Claude uses to wait for async calls therefore goes on the request that opens the thread, the create request. Forgetting it costs a replay: send the conversation again as a new create request with the wait tool declared. Because `tools` differs in that replay, some models require the `thinking` blocks to be dropped from it.